The sample `eval_feedback` in the `grading.json` schema of Anthropic's skill-creator plugin illustrates a weak kind of assertion. `eval_feedback` is the optional field where the grader agent suggests improvements to a skill's evals. In the sample, the assertion "The output includes the name 'John Smith'" draws the reason "A hallucinated document that mentions the name would also pass", and the `overall` comment reads "Assertions check presence but not correctness."